A pasted spec sheet or note may leave some listing fields uncovered, so one reply has two jobs: carry the supplied facts into the listing in the brand's voice, and name the uncovered fields as open questions. Both belong in the same response to the operator, the staff member who pasted the material. Claude receives this instruction from catalog-listings, a merchant-agent skill in Anthropic's anthropics/commerce-agents repository on GitHub.